The developer of a school newsletter bot finishes Slack's OAuth flow and ends up with more than an access token: a renewal token, an app ID, an app secret and a token URL. She is unsure where these extra values belong. In Claude Managed Agents (beta), an `mcp_oauth` credential stored in a vault (the holder of MCP server credentials) has a `refresh` block for them, nested in the `auth` array. It holds five fields: `token_endpoint`, `client_id`, `scope`, `refresh_token` and `token_endpoint_auth`. The last is itself an array with a `type`, for example `client_secret_post`, and the `client_secret`. In PHP:

```php
$refresh = [
    'token_endpoint' => 'https://slack.com/api/oauth.v2.access',
    'client_id' => '1234567890.0987654321',
    'scope' => 'channels:read chat:write',
    'refresh_token' => 'xoxe-1-...',
    'token_endpoint_auth' => [
        'type' => 'client_secret_post',
        'client_secret' => 'abc123...',
    ],
];
```

She passes this as `'refresh' => $refresh` within the `auth` argument of `$client->beta->vaults->credentials->create`.